**Q: `claude agents` shows a session as waiting. How can a script find out what it's waiting on?**

Read the `waitingFor` field. Claude Code 2.1.162 added it to the JSON output of the agents command:

```bash
claude agents --json
```

The `waitingFor` value shows what a waiting session is blocked on, for example a permission prompt.

One release earlier, Claude Code 2.1.161 had improved the rows in `claude agents` for work that is fanned out. Those rows show a `done/total` count ahead of the detail, and peek shows the longest-running item. So `waitingFor` tells you what is blocking a session, while `done/total` reports progress on fanned-out work.